**Q: I've wired up plenty of OAuth apps. For the Zoom REST API, am I right that the Zoom plugin treats the access and refresh tokens as something apart from the regular `.env` keys?**

You are right. The rest-api skill of the Zoom plugin, located at `partner-built/zoom-plugin` in Anthropic's knowledge-work-plugins GitHub repository, has an environment variables reference that places these two names under the heading "Runtime-only values":

```
ZOOM_ACCESS_TOKEN
ZOOM_REFRESH_TOKEN
```

Neither appears in the reference's table of standard `.env` keys. That table holds five entries: `ZOOM_CLIENT_ID`, `ZOOM_CLIENT_SECRET`, `ZOOM_ACCOUNT_ID`, `ZOOM_REDIRECT_URI` and `ZOOM_WEBHOOK_SECRET`, each listed with a place in Zoom Marketplace to find it.